**Q: We do manual fraud reviews and they're slow. What does Inscribe automate, and how much faster did it get?**

Inscribe's AI Risk Agents, which are powered by Claude, automate document verification, fraud detection and risk analysis while maintaining strict data privacy standards. Anthropic's article "Building AI agents for startups," dated November 3, 2025, reported that they reduced fraud review cycles from 30 minutes to 90 seconds. The article also said Inscribe saw a 70x increase in review output for its customers, which are financial institutions. Anthropic included the case among its examples of startups using agents to scale operations.